`getAccessToken()` is the authentication helper in the meeting dashboard example of the Zoom plugin for Claude (`anthropics/knowledge-work-plugins`). It joins `ZOOM_CLIENT_ID` and `ZOOM_CLIENT_SECRET` with a colon, base64-encodes the result and sends it as Basic authorization. The request is a POST with a null body to Zoom's OAuth token URL, carrying `grant_type=account_credentials` and the account ID in the query string. It returns `access_token` from the response.

```javascript
async function getAccessToken() {
  const credentials = Buffer.from(
    `${process.env.ZOOM_CLIENT_ID}:${process.env.ZOOM_CLIENT_SECRET}`
  ).toString('base64');
  
  const response = await axios.post(
    `https://zoom.us/oauth/token?grant_type=account_credentials&account_id=${process.env.ZOOM_ACCOUNT_ID}`,
    null,
    { headers: { 'Authorization': `Basic ${credentials}` } }
  );
  
  return response.data.access_token;
}
```